A senior developer maintains homemade patches around her automation framework and wants to know whether teams ever get to delete such code when the vendor ships an improvement. Freedom Forever did. The solar installer builds on Claude Agent SDK and benefits automatically as the SDK improves. Rob Richardson, its VP of Product, gave an example: "When structured outputs rolled out, we stripped out our custom workarounds and just turned it on." He added, "That kind of speed matters." The company also used Claude Code, Anthropic's command-line tool for agentic coding, to build much of its internal tooling, benchmarks and reporting infrastructure. In Freedom Forever's setup, Claude Agent SDK runs the production agents, while Claude Code helped build much of the tooling around them.